**Q: I keep pasting the same "review these files for readability" instructions every time Claude Code spins off a helper. At what point should I make that permanent?**

You've reached it. When you keep spawning the same kind of worker with the same instructions, define a custom subagent. A subagent is a specialized assistant in Claude Code that runs one type of task in its own context, and a custom one can have its own prompt, tool restrictions, permission modes, hooks and skills. It is a Markdown file with YAML frontmatter:

```markdown
---
name: code-improver
description: Scans files and suggests improvements for readability, performance, and best practices. Use after writing or modifying code.
tools: Read, Grep, Glob
model: sonnet
---

You are a code improvement specialist. For each issue you find, explain
the problem, show the current code, and provide an improved version.
```

Save it in `~/.claude/agents/` to use it in every project on your machine.